A reader looking for the valuation analysis in a report assembled by the initiating-coverage skill should find it on pages 31-40, after financial analysis and projections (18-30) and before the appendices (41-50). The front of the document opens with a one-page Investment Summary in INITIATING COVERAGE format, followed by thesis and risks on pages 2-5 and the Company 101 material on pages 6-17. That page plan is defined for Task 5, Report Assembly, in the anthropics/financial-services repository.